**Quick one: we have an eval suite but never recorded durations. I wrote a little timer for our Claude API calls. Does it belong in the app or somewhere else?**

Add it to the runner of your eval, the script that executes the test tasks. That is the home for code written to time Claude API calls. It also suits how latency changes are judged: a change counts as a win only when the eval shows quality held and a measurement shows the wait fell on your workload.

There is one other placement. Where the application has no logging of its own, the timing code goes behind a flag. Running the timed tasks still makes billed API calls, so have that spend approved first.